**Design Note: Using an Eval Runner's Records Before Round 1**

This note describes how the output of an eval runner supports the checks that precede hill-climbing, the loop of changing a Claude-powered app and re-scoring it on a fixed eval (`/claude-api hillclimb`).

**Per-instance results.** The headline number is recomputed from the individual values in `results.jsonl`. A manifest's aggregate field is never the figure we report, since mean-vs-sum and similar aggregation mixups can pass for a breakthrough until someone checks by hand.

**Failure records.** A zero can mean that the grader rejected the output or that the harness failed. We classify every zero-scoring baseline case as one or the other by reading the per-case error field or the errors sidecar, wherever the runner records failures. Harness-error cases are removed from the scored denominator before the first round.

**Stored transcripts.** When a rubric or a ground-truth value proves wrong, we correct it and re-grade the baseline in place before round 1. The judge runs again over the transcripts already saved, and the model does not need to be re-run.

**The served model.** For one smoke case we read `model` from the response, not from our config. A silent server-side substitution would invalidate every comparison the climb makes.

**Retries.** Request retries back off with jitter, and they are counted instead of being absorbed without a trace.

The last two properties depend on which runner is in use:

| Runner | Served-`model` check and retry behavior |
|---|---|
| `runner-scaffold.mjs` | Asserts both by default |
| User-supplied runner | Must be checked for both |